# Seven things to remove before batching a Claude request

Seven items trigger a validation error when a Claude Messages request is submitted for asynchronous batch processing. Five are parameters or values: `fallbacks`, `speed`, the beta `server_timeout_minutes`, `stream: true` and `max_tokens: 0`. The remaining two come from Async tools: the `wait_20261101` tool and a `status` field on a `tool_result` block. Outside this small set, nearly anything valid for the Messages API can also go into the Message Batches API.